**Q: I set `enable_web_search` and `thinking_mode` for the commerce-agents shopping agent, the way I did on the Messages API runtime. Now I'm on the Claude Agent SDK runtime, so what am I missing?**

Neither setting is applied in `shopping_agent_sdk`, and memory extraction isn't either. Each of the three has its own route in this runtime:

- **Memory extraction:** your host calls `toolset.memory`, on the toolset that `make_options` returns.
- **`thinking_mode`:** the effort is passed as `options.effort`.
- **`enable_web_search`:** your host adds the Claude Code CLI's web tool, because the options mount no built-in tool besides `Skill`.